**What comes back after creating a Managed Agents deployment?**

*I'm writing a parser for the response of `POST /v1/deployments` and would like to know the fields before I make a real call.*

On success, the Claude API's Create Deployment endpoint (Managed Agents beta) answers with status 200 and an object whose `type` is `"deployment"`. Its `id` starts with `depl_`, as in `depl_011CZkZcDH3vPqd7xnEfwTai`.

Besides `id` and `type`, Anthropic's example response contains these keys: `agent`, `archived_at`, `async_tools`, `created_at`, `description`, `environment_id`, `initial_events`, `metadata`, `name`, `paused_reason`, `resources`, `schedule`, `status`, `updated_at`, `vault_ids` and `budget`.

Build in some tolerance: `budget` is optional and absent when no budget is set, and `schedule` is null for a manual-only deployment.